When a browser toolset in Anthropic's TypeScript SDK (beta) builds cleanly yet turns down everything Claude tries, check the value given for the approval callback. One value gets past the constructor's check that `javascript_exec` and `file_upload` have an approver, and then blocks all members, meaning every action the toolset offers and not merely those two. That value is `confirm: null`. Supplying a function that returns `true` for the calls you accept lets them run.